**Every Claude Code request to Claude Platform on AWS returns `403 Forbidden`**

*I'm logged in to AWS just fine, yet every prompt fails with `403 Forbidden`, and our CI job gets `AccessDenied`. Shouldn't valid credentials be enough?*

Valid credentials still need the right permissions. The likely cause is that the IAM principal Claude Code resolved, meaning the AWS identity it is acting as, isn't allowed to invoke the Anthropic service in your workspace.

Inspect the role attached to your AWS profile or, for CI, the role on the runner that started Claude Code. It needs two sets of permissions: the `aws-external-anthropic` actions from the IAM action reference, and the AWS STS actions that API calls require as well. Check too whether `ANTHROPIC_AWS_API_KEY` is set, because that key takes precedence over your AWS credentials.